Tomás has just joined a nonprofit's fundraising team as a copywriter. Before drafting anything new, he wants to see which email layouts and pieces of content the team already keeps in Braze, so that he doesn't duplicate them.

The Braze connector for Claude lists two read tools for content blocks and two for email templates:

```
get_content_blocks
get_content_block_info
get_email_templates
get_email_template_info
```

Each pair follows the same naming pattern: a plural tool such as `get_email_templates`, and a singular tool ending in `_info` such as `get_email_template_info`. The plural names fit his survey of what exists, and the `_info` names fit a closer look at one block or template. Content blocks and email templates are also two of the three areas with write support, through `create_content_block` and `create_email_template`, should he find a gap to fill.